Decryption by Agent Proxy happens in two Claude Tag configurations. An allow entry causes requests to its hosts to be decrypted. A block entry covering only some methods or paths of a host causes requests to the rest of that host to be decrypted. In either case client certificates and certificate pinning break, so some tools can fail. Both entry types are domain entries, the rules in a Bundle that let requests through or refuse them, and both are managed with the Claude Tag API (beta, for Claude Enterprise organizations only).